# Audience Strategies before and after Claude: a comparison

Audience Strategies is a small, Europe-based company in the entertainment industry and a Claude Enterprise customer. With the Night Time Industries Association (NTIA), it produces the annual "State of Electronic Music" report, which sets out for policymakers the cultural and economic impact of the UK's £2.4 billion electronic music sector. Anthropic's case study of the company reports these changes after the team adopted Claude:

| Measure | Earlier approach | With Claude |
|---|---|---|
| Report creation timeline | 3 months | 4 weeks |
| Writing phase | 4 weeks | A few days |
| Preparation and analysis per interview | 2 hours | 25 minutes |
| Topics covered | Baseline of previous reports | 30% more |

Under the earlier approach, the team worked through dozens of interviews and hundreds of thousands of words by hand. Founder David Boyle said that this "required hundreds of hours of work, making it hard to justify commercially despite the report's importance." A second cost came after publication. By Boyle's account, the team finished the report without the energy for the advocacy phase, and the report's impact was limited as a result.

Boyle described a different outcome for 2025: "The 2025 project wouldn't have been completed without Claude, given our late start and compressed timeline." He also said that the team now has the capacity to engage with policymakers, speak at industry events, and work directly with stakeholders to implement the report's recommendations.